# Risk Register: What Remains After You Isolate a Claude Agent

Sandbox-runtime (OS-level isolation without containers) and Docker containers both restrict Claude Code and Agent SDK agents. Each leaves specific risks open.

**Risk 1: kernel escape from sandbox-runtime.**
*Cause:* Sandboxed processes share the host kernel, unlike VMs, so a kernel vulnerability could theoretically enable escape.
*Response:* Accept the risk if your threat model allows it. If you need kernel-level isolation, use gVisor or a separate VM.

**Risk 2: allowlist bypass in sandbox-runtime.**
*Cause:* By default, the built-in proxy decides from the client-supplied hostname whether a connection is allowed, and it doesn't terminate or inspect encrypted traffic. Domain fronting or a similar technique can potentially let sandboxed code reach hosts that aren't on the allowlist.
*Response:* Where stronger guarantees are required, put a TLS-terminating proxy in place that inspects the traffic.

**Risk 3: escape from a container.**
*Cause:* Containers are built on Linux namespaces. Each one has its own view of the filesystem, the process tree and the network stack, yet it still shares the kernel with the host.
*Response:* Limit the damage with `--userns-remap`, which maps container root to an unprivileged user on the host. Plan for daemon configuration, which this option requires.

**Risk 4: attacks between containers.**
*Cause:* Inter-process communication that isn't isolated can be used for cross-container attacks.
*Response:* Apply `--ipc private`, which isolates inter-process communication to prevent them.